**Keeping Claude Code current when background updates are off in Claude for Government**

New Claude Code versions do not install in the background on devices set up for Claude for Government, since the administrator-placed managed settings disable that behavior. Someone has to deliver each version to the command-line tool, which is in early access in Claude for Government. One option is for IT to push releases through software deployment tooling. The other is for users to update: through their package manager if that is how Claude Code was installed, or, on the standard installer, with this terminal command:

```bash
claude update
```